**Q: I've reviewed launches for years and have seen plenty of checklists. What makes the product-legal launch-review skill any different from one?**

The skill's own answer is the team's risk calibration table, the `## Risk calibration` section of the plugin's CLAUDE.md, which records what blocks a launch and what is merely FYI at your company. The launch-review skill in Anthropic's claude-for-legal repository calls that table "the difference between this skill and a generic checklist" and tells Claude to match the team's actual practice. It gives an example. If the table says "new data collection → PIA, ships in 1-2 days," where a PIA is a privacy impact assessment, the review should not say "this might require a full DPIA and regulatory consultation." A DPIA is a data protection impact assessment.